Rafael connects Claude Code to an MCP server for his team's ticket system. Now and then the server asks him to fill in a form or open a link, and the request sits unnoticed while he is in a meeting.

MCP calls such a request an elicitation, and the `Notification` hook has four types for it. `elicitation_dialog` fires when an MCP server opens an elicitation form. `elicitation_url_dialog` fires when a server asks him to open a browser URL. Both wait until he hasn't typed for about six seconds, which makes them the ones to alert on. The other two report progress: `elicitation_complete` fires when a server says a URL-mode elicitation is complete, and `elicitation_response` fires when an elicitation response goes back to the server.

```json
{
  "hooks": {
    "Notification": [
      {
        "matcher": "elicitation_dialog",
        "hooks": [
          { "type": "command", "command": "/path/to/form-alert.sh" }
        ]
      }
    ]
  }
}
```

A second entry with the matcher `elicitation_url_dialog` covers the links.